Tax season is over, and Devon, an accountant at a firm on a Claude Enterprise plan, wants a tidier sidebar. Months ago he installed the firm's packaged workflow for preparing client letters, and he hesitates to switch it off in case he can't get it back next spring.

That workflow is a skill, an add-on that gives Claude specialized knowledge and procedures, and Devon got it from his organization's directory. On Team and Enterprise plans, a skill installed from the directory can be toggled off, and doing so takes it out of his sidebar. The skill itself stays in the directory, so he can re-enable it later. He reaches the directory in Cowork by clicking "Customize" ("Explore" in the new look) in the left sidebar and then the "+" button.